**Q: I've always used `/fork` in Claude Code to spin off a subagent. Now it creates a whole separate session. Where did the old behavior go?**

It moved to `/subtask` in Claude Code v2.1.212. That release gave `/fork` a new job in interactive sessions: copying the conversation into a new background session while the original kept running. A background session is a full Claude Code conversation that runs without a terminal attached, and it appears as a row in agent view, the research-preview screen opened with `claude agents`.

For the forked subagent you were used to, run `/subtask`. There was one exception: with agent view turned off, `/fork` kept the forked-subagent behavior.